# Design note: provisioning users on Chat and Chat + Claude Code Enterprise plans

**Scope.** This note covers Claude Enterprise organizations on the legacy Chat and Chat + Claude Code seat types that add users through JIT or SCIM provisioning. A Chat seat gives access to Claude on web, desktop and mobile apps. A Chat + Claude Code seat adds Claude Code.

**Default behavior.** When JIT or SCIM adds a user, Claude Enterprise assigns the highest seat type available. That means a Chat + Claude Code seat whenever one is available, so a newly provisioned user can end up on that seat even if they don't need coding workflows.

**Two ways to control the result.**

- *Correct it afterward.* Admins and above can manually reassign a provisioned user's seat type in **Organization settings > Members**.
- *Set it at provisioning.* Advanced Group Mappings work with JIT or SCIM to provision users directly to a specific seat type, so the user starts on the intended seat instead of the highest available one.

**How long this setup lasts.** For most organizations, the two-seat model ends at the next renewal. On signing a new contract, they move to the single Enterprise seat, which covers Claude Code, Cowork, Chat and more. HIPAA-ready organizations do not make this move: they are provisioned with separate Chat and Chat + Claude Code seat types and are not eligible for the unified seat type. Questions about an upcoming renewal go to the organization's Anthropic Contact or Anthropic's Sales team.